**Q: One module transformed. What next?**

In the code-modernization plugin, that depends on whether the current phase is finished. The modernization brief, `analysis/$system/MODERNIZATION_BRIEF.md`, divides the work into phases and lists the modules in each, with `$system` naming the legacy system. After `modernize-transform` finishes a module, the next step is the brief's next module. When the phase is done, the next step is this command instead:

```
/code-modernization:modernize-harden $system
```

If `modernize-transform` is run without a module argument, Claude reads the brief and picks the first module of the earliest `transform` phase that has no `TRANSFORMATION_NOTES.md` yet.